**Q: What data should I gather before asking Claude for a reorder plan with the inventory-planner skill? I'm missing delivery times for a couple of suppliers.**

A: For each item, the inventory-planner skill in Anthropic's Small Business plugin needs the SKU, name, units sold by date, current stock on hand, unit cost, unit price, vendor, and lead time (how long an order takes to arrive) if known. Gaps in lead time are handled: a missing one is asked for once and then remembered. Know when your stock was counted, too. The skill tells Claude to say what date the count is as of, because a stock figure two weeks old produces a stockout date that is two weeks wrong.